**Collecting OpenTelemetry data from sessions on SSH hosts**

For a Claude Desktop session over SSH to get the organization's OpenTelemetry export configuration, the collector must not be addressed as `localhost` on the device. With any other collector address, Claude Desktop hands five settings to the remote host that runs Claude Code: `otlpEndpoint`, `otlpProtocol`, `otlpHeaders`, `otlpResourceAttributes`, and `otlpContentCapture`. The `service.name` value won't tell remote sessions apart from local Code sessions, since both kinds use the same one.